**Shell commands that reach more than an administrator expected**

With the Claude Code sandbox on, shell commands may be able to write to more places or connect to more domains than the managed settings alone suggest. A possible cause is an `Edit` or `WebFetch(domain:...)` allow rule that a developer placed in a user, project, local or `--settings` file. Such rules can still widen the reach of sandboxed shell commands, and this holds even when the organization has set `allowManagedPermissionRulesOnly` to limit permission rules from those same files.